A tool that pins certificates or presents a client certificate can stop working in an Anthropic-hosted Claude Tag environment after its host is allowed in a Bundle. An `Authorization` header set by Claude can also disappear from requests to certain Anthropic and GitHub hosts, with `ghcr.io` as one example. Both effects trace to how Agent Proxy treats an allow entry's hosts: it decrypts their requests, and for those particular hosts it strips the header. Allow entries are part of the beta Claude Tag API for Claude Enterprise organizations only.